The Zoom plugin is a partner-built Claude plugin for planning, building and debugging Zoom integrations, kept in the anthropics/knowledge-work-plugins repository on GitHub. Its ui-toolkit skill contains a troubleshooting page titled "Common Issues", stored at `partner-built/zoom-plugin/skills/ui-toolkit/troubleshooting/common-issues.md`. That page offers quick diagnostics for the web version of the Zoom Video SDK UI Toolkit. It covers unstyled UI, server-side rendering errors, sessions that fail to join, blank or cropped rendering, and requests for granular UI components.